A finance systems administrator wants the stored key that Claude uses from Slack to cover an additional path on the invoicing service. He would like to edit the existing entry and keep its identifier.

Update Bundle Credential in the Claude Tag beta organization API does that for a credential held by a Bundle, the set of grants attached to Slack channels or workspaces:

```
POST /v1/organizations/claude_tag/bundles/{bundle_id}/credentials/{credential_id}
```

The credential keeps its identifier, and fields left out are unchanged. If any field is refused, no field is stored, so a rejected request leaves the credential as it was.

His edit lets the credential match requests it did not match before, so he must include the secret in the request. The same requirement holds for an update that changes a setting in `auth`. A credential whose `read_only` is true is changed in claude.ai instead.